**If my session store goes down, does the agent crash?**

*I assumed a failed write to my `SessionStore` would throw and stop the query. Claude Agent SDK, TypeScript.*

The query keeps going. Writes to a `SessionStore`, the adapter that mirrors transcripts to durable storage, are best-effort. When the Claude Agent SDK can't deliver a batch, it drops that batch, emits a `{ type: "system", subtype: "mirror_error" }` message, and continues. The dropped batch is then missing from the store, so alert on these messages if store durability matters to you. In this sketch, `prompt` and `sessionStore` are your own values:

```typescript
for await (const message of query({ prompt, options: { sessionStore } })) {
  if (message.type === "system" && message.subtype === "mirror_error") {
    // raise an alert
  }
}
```